**Q: Syntax and options for starting a Ralph loop?**

With the Ralph Loop plugin for Claude Code, the `/ralph-loop` command starts a loop in your current session:

```bash
/ralph-loop "<prompt>" --max-iterations <n> --completion-promise "<text>"
```

The quoted `<prompt>` is your task description, which is fed back unchanged on every iteration. Two options control when the loop ends. `--max-iterations <n>` stops it after N iterations, and its default is unlimited, so leaving the option out places no cap on the count. `--completion-promise <text>` sets the phrase that signals completion. The plugin's README advises always setting `--max-iterations` as a safety net against infinite loops.